# Briefing: The Finished Standard for an Initiation Report

**Subject:** Task 5 (Report Assembly) of the initiating-coverage skill, part of the equity-research plugin in Anthropic's financial-services GitHub repository.

Task 5 is the last step of the skill. It assembles the company research, financial model, valuation analysis and charts from Tasks 1-4 into one DOCX equity research report. The workflow ends with a final reminder to Claude about what that report must be.

**Status of the document.** The reminder rules out three lesser forms by name. The output is not a draft, not a summary and not an outline. Claude is told to deliver the final publication-ready report.

**Size.** Every section of the report is to be written in full, and 10,000-15,000 words is stated as the minimum. The document must reach a minimum of 30-50 pages. Those pages should sit at 60-80% page density, which the workflow pairs with a rule that every page carry both text and visuals.

**Exhibits.** All 25-35 charts from Task 4 are to be embedded throughout the report. Every table is to be extracted and included, and 12-20 tables is the minimum.

**Quality bar.** The reminder closes by asking for institutional-quality research "worthy of a $1M+ investment decision."

That phrase describes the standard the workflow sets for the writing. The repository's README separately states that nothing in it constitutes investment advice, that its agents draft analyst work product for review by a qualified professional, and that every output is staged for human sign-off.